`TRANSFORMATION_NOTES.md` is the completion marker for the transform stage of the Code Modernization plugin. It is expected in each `modernized/$system/<module>/` directory (`$system` is the system's name), where `modernize-status` also checks whether tests are present. The reimagine stage works differently: its output goes to `modernized/$system-reimagined/`, includes per-service acceptance tests, and is marked complete by the `CLAUDE.md` handoff. Reimagine does not write `TRANSFORMATION_NOTES.md`.